Max users were first in line for a beta that lets their sessions and files travel with them on any device, with other plans set to follow and the rollout spread over several weeks. That beta was the mobile and web release of Claude Cowork, Anthropic's product for handing tasks to Claude, which Anthropic announced on July 7, 2026.